**Q: When Scan Codebase in the Claude Security plugin flags a vulnerability, what information comes with it?**

Five pieces of information accompany each finding from Scan Codebase, the whole-repository scan in the Claude Security plugin for Claude Code. You get a severity, a CWE category that classifies the kind of weakness, and a description of the potential impact. You also get reproduction steps and a suggested path to remediation. The remediation path is a suggestion attached to the finding; producing an actual patch is the job of a separate option in the plugin, Suggest Patches, which works from confirmed findings. The plugin is in beta.